**Why a turn was cut off in a Claude Desktop SSH remote session**

A turn that stops partway through an SSH remote session can come from a recent administrative change. When a device makes its first connection to a host with preinstalled programs after the change, Claude Desktop shuts down the remote server it previously launched from the home directory, and the work beneath that server ends too. Users can pick the conversation up again later. This happens on devices where `sshHostProgramsPreinstalled` has been turned on.